**Q: First device profile for Claude Desktop deployed. WSL sessions now blocked, shell commands on the Macs have no network. Why?**

Both are effects of a computer's first device profile, as described for Claude Desktop v5.11492.0 (2026-11-12). The first profile blocked WSL sessions until `disableWslSessions` was set to `false` machine-wide. Where settings had been made in Setup, it also cut off network access for Code's shell commands on macOS and Linux until `coworkEgressAllowedHosts` was set.

Where you set that second key matters. If the profile left the Setup settings in place, as one with only `remoteFileDownloads` (beta), `builtinBrowserClientCertificateHosts` or `deploymentLogo` did, `coworkEgressAllowedHosts` belonged in Setup. Putting it in the profile would replace the Setup settings.